The computer toolset, version `computer_toolset_20260801`, is sent with no beta header, no `name` and no display size:

```json
{"type": "computer_toolset_20260801"}
```

It takes over from `computer_20251124` where that tool draws the 400 `does not support tool types: computer_20251124`. The rejection occurs on Claude Opus 5.6 and Claude Sonnet 5.6, on Claude Opus 5.5 when called on the Claude API, and on Claude Fable 5.2 and Claude Mythos 5.2 everywhere other than Amazon Bedrock. Swapping the definition is only part of the job, because the agent loop must be updated to handle member tool calls.